Weekly and Monthly are two of the report cadences in the StockPilot weekly-report skill, in Anthropic's anthropics/cwc-workshops repository. The Weekly report, for Monday, gives three things per warehouse: top concerns, open purchase orders (POs) aging past their lead time, and SKUs below reorder point for more than 5 business days. The Monthly report is the supplier review, covering suppliers whose on-time rate slipped and SKUs whose primary supplier may need changing.